**Q: My understanding is that Claude Security's config audit blames the product, not the operator, when two sensible settings together turn off a security check. Is that right?**

Yes. The Configuration Interaction Audit in the Claude Security plugin for Claude Code (stage 3 of its attack-surface-analysis skill) draws that line. It regards one misconfigured option as an operator error. A pair of options that are each reasonable alone, yet together silently disable enforcement, it regards as a product defect. The stated reason is that "no operator can be expected to know the cross-product of every option against every other," so the person writing the configuration cannot fairly be expected to foresee the interaction.